At a weekend hackathon, four people are building a museum audio-guide app. Three have Macs and one has a Linux laptop, and they all want to call the Claude API from a terminal without writing a program first. They need a tool that everyone can install quickly.

The `ant` CLI, the command-line tool for the Claude API, covers all four machines. One curl command installs it on macOS, Linux or Windows Subsystem for Linux (WSL):

```bash
curl -fsSL https://platform.claude.com/install/ant.sh | sh
```

The Mac users have a second route if they already manage software with Homebrew:

```bash
brew install anthropics/tap/ant
```

The Homebrew option is listed for macOS, so the teammate on Linux uses the curl command. With the CLI installed, each person can run `ant auth login` to sign in through the browser.